A wedding-planning app has moved its vendor-booking agent off a token that the founder supplied by hand. Tidying up, the developer is about to archive the old vault entry and call the migration finished.

The replacement is a `wag` credential, used by workload authorization grants (beta) in self-hosted Claude Managed Agents so that the server gets an OAuth access token for the agent. When such a credential replaces another, archiving the earlier one falls short, because archiving can leave a secret stored.

Two actions close out the old access. Once nothing uses the earlier secret, the developer revokes it at the place where it was issued. The developer also deletes its credential from the vault. The new grant should have passed its session tests before agents rely on it.